**Four Audiences Compared in the S&P Global Tear-Sheet Skill**

A tear sheet from the S&P Global plugin's tear-sheet skill, published in anthropics/financial-services, is tailored to one of four reader groups. The choice determines which reference file Claude reads and whether comparable companies (comps) matter.

| Audience | Readers and purpose | Reference file | Listed as needing comps |
|---|---|---|---|
| Equity Research | Buy-side/sell-side analysts evaluating an investment | `references/equity-research.md` | Yes |
| IB / M&A | Bankers profiling a company in transaction context | `references/ib-ma.md` | Yes |
| Corp Dev | Internal strategic teams evaluating an acquisition target | `references/corp-dev.md` | Yes |
| Sales / BD | Commercial teams preparing for a client meeting | `references/sales-bd.md` | No |

All four files have the same job: they set out sections, a query plan, formatting guidance and default page length.

Comps that the user names get explicit queries for financials and multiples. Without named comps, Claude works with the peer data that the tools return or finds peers in the company's sector through the competitors tool.

One formatting rule is tied to a single template. Every audience's tables are built with the skill's `createTable(...)` function, which handles non-numeric content too because it right-aligns numeric cells only, but M&A activity tables in the IB/M&A template are passed `{ accentHeader: true }`.

Volunteered context shapes the synthesis sections, such as Strategic Fit, Conversation Starters and Deal Angle. A user may mention the acquirer, what they sell or the likely buyers, and Claude is told to use such remarks when offered without prompting for them.